# The Google Sheets workbook in the tabular-review skill

The corporate-legal plugin in Anthropic's claude-for-legal GitHub repository contains a skill called tabular-review, which lays out a set of reviewed documents as a grid. One of its reference files, `gsheets-output.md`, is a Google Sheets output spec for teams on Google Workspace. The structure matches the skill's Excel output and only the mechanics are native to Sheets. When both Excel and Sheets are available, the spec tells Claude to ask the user which one they prefer instead of guessing from its environment.

## Four sheets

| Sheet | Contents |
|---|---|
| `Review` | The main grid |
| `Flags` | One row for each flagged cell |
| `_schema` | Column definitions taken from `.review-schema.yaml` |
| `_summary` | Counts, flagged columns and a verification reminder |

## Layout of the main grid

Row 1 of `Review` is a merged cell that carries the work-product header. Row 2 holds the column labels. From row 3 down, every document gets one row. Column A gives the document's name or a link to it, and columns B onward correspond one-to-one to the columns defined in the schema.

## Fixed rules

The Sheets spec repeats the prohibitions of the Excel spec. The workbook contains no confidence percentages and no truncated quotes. Merged cells are barred from the data region, even though the header in row 1 is itself a merged cell. The `_schema` and `_summary` sheets are always written.